**Turning off the console on a self-hosted Managed Agents server**

A self-hosted Claude Managed Agents server serves its console by default. An operator who doesn't want the console served changes one setting from `true` to `false` in the server's YAML settings file, then restarts the servers and checks that they started. The environment variable for this option is `CMA_CONSOLE__SERVE`, and the key in the settings file is `console.serve`.